**Does the self-hosting exception carry over to HIPAA?**

*Reading up on Claude Managed Agents, I noticed that self-hosted setups get an exception for zero data retention. I assume HIPAA has a similar carve-out, or that at least some pieces of the product qualify?*

Neither assumption holds. Claude Managed Agents, currently in beta, is not eligible for HIPAA, and that status applies to all Managed Agents sub-features. The exception you noticed belongs to a different item: Managed Agents is not eligible for zero data retention (ZDR), except for self-hosted Managed Agents under Legacy ZDR. The HIPAA status comes with no such exception. Using only part of the product doesn't change the answer, and the endpoints covered are `/v1/agents`, `/v1/sessions` and `/v1/environments`.